**Q: Do I need to configure anything so Claude Code stops searching `node_modules`? We also have a vendored SDK committed to the repo.**

For `node_modules/`, usually not. Claude Code's content searches respect `.gitignore` by default, so anything already listed there, such as `node_modules/`, `dist/`, or `build/`, stays out of search results.

The vendored SDK is checked in, so it needs a different tool, and the same goes for committed generated code. Add `Read` deny rules under `permissions.deny` in a settings file to block Claude from opening those files:

```json
{
  "permissions": {
    "deny": [
      "Read(./**/vendor/**/*)"
    ]
  }
}
```

These rules cover Claude's built-in file tools. A Bash search like `grep -r` or `find` over a directory containing denied files still includes them in its output.